Three cloud platforms can supply the credentials for using Claude inside Excel, PowerPoint, Word, and Outlook: Amazon Bedrock, Gemini Enterprise Agent Platform, and Microsoft Foundry. An organization can therefore deploy through its preferred cloud among these, and signing in with a Claude account is the other option. According to Anthropic, the product fits within the compliance framework an organization already has. The product is Claude for Microsoft 365.